**Q: We want Claude in Slack to use our Datadog key in the on-call channel but not everywhere else. How do we limit which channels get it?**

Store the key in a connector and put that connector in a bundle. In Claude Tag, a connector holds the credential Claude uses to reach a system such as Datadog, and bundles are managed under **Claude's access** in admin settings. A connector placed in a bundle travels with that bundle, so admins choose channel by channel which sessions can use its credential. Give the bundle to the on-call channel and leave it off the others.

An environment variable would not give you that control, because every session on the environment reads it and Claude can print it.